# Worked example: a "send later" plan, from request to shareable file

Suppose a user runs `/html-plan add send later to the composer` with the html-plan plugin from anthropics/claude-plugins-community. Three pieces of that job are shown below.

**Recording the request.** The plan opens its reasons with `doc-quote`, the block that gives the requester's own words. Because the request came from the prompt, `via` is `prompt`; the other permitted values are `slack`, `github`, `doc`, `email`, `meeting` and `transcript`. The wording is quoted rather than paraphrased, with `…` marking the cut. Following the skill's example, the quote sits in a thread whose summary begins with "Why".

```html
<details class="thread"><summary>Why · 2 requests</summary>
  <doc-quote via="prompt" from="the user">add send later to the composer… it must never go out early</doc-quote>
  <doc-quote via="github" from="dana" at="2026-03-02" href="https://…">…</doc-quote>
</details>
```

The second quote adds `at` and `href`, giving a date and a link.

**Showing the files.** If none of the main blocks suits the point about file layout, `doc-tree` lists the files by indentation. The line `+ scheduled/     # all new` under `server/src/` flags a new folder, while `~ mail/send.ts   # called, not changed` uses the changed mark and explains itself after the `#`.

**Packing.** The author then runs the packer against the repository:

```
node runtime/pack.mjs plan.html --root <repo>
```

It writes `plan.packed.html` with the runtime and local images inlined. Its reading is confined to the root folder and the folder holding the page, and files that appear to contain a secret are refused. At the end it names each file whose code is now embedded, and the author goes through that list before sharing the plan.